In sessions with async tools, Claude Managed Agents (beta) has Claude call custom tools from scripts instead of directly, and this delays when `web_fetch` may use a URL from a custom tool's result. Claude must first read that the script has ended. After that, Claude must write the whole URL in a message or a later script. The URL can then count as coming from an accepted source, unless the result is marked `is_error: true`. This applies even to a tool that only repeats input a script built.